A catering business has been approved for the workload authorization grants beta, and its developer wants the order-routing agent on Claude Managed Agents to call the kitchen system's MCP server as itself. She needs the sequence from nothing to a running session.

There are five steps:

1. Create a vault to hold the credential. With the Python SDK:

```python
vault = client.beta.vaults.create(display_name="Service accounts")
print(vault.id)
```

2. Add a credential to that vault with `type` set to `wag`, using the printed vault ID.
3. Copy the `issuer` URL from the `auth` object in the response.
4. Register that issuer with the MCP server's authorization server and give the agent access there.
5. Reference the vault when creating a session, the same way as any other vault.

The MCP server must support these grants, and the agent must already declare it.